**Refusing `file:` and `javascript:` addresses in browser use**

Suppose Claude asks your browser to open a `file:` or `javascript:` address. The Claude API doesn't filter the URLs Claude opens, so your own handler has to reject the request with an error result; only `http` and `https` should load. A bare host with no scheme is read as `https://`, and the words `"back"`, `"forward"` and `"reload"` step through history. After a call succeeds, reply with a brief acknowledgment and attach a `browser_state` block whenever the URL or title of the tab is different. All of this describes `navigate` (`url`, optional `tab_id`) in the browser use tool, `browser_toolset_20260801`.